The Claude API's Messages API supports threshold compaction (beta; automatic summarizing of older context at a token trigger) on these models:

- Claude Fable 5.2, 5.1 and 5
- Claude Mythos 5.2, 5.1, 5 and Claude Mythos Preview
- Claude Opus 5.6, 5.5, 5, 4.8, 4.7 and 4.6
- Claude Sonnet 5.6, 5.5, 5 and 4.6
- Claude Haiku 5.5

Cloud platforms have their own lists, some of them shorter.